**Re-running failures at higher effort**

Re-running failures is a Claude Platform cost technique for work whose outputs can be checked, for instance by tests or a verifier. It relies on effort, the per-request level that trades cost for intelligence. Every task first runs at `low` effort, and only the ones that fail the check run again at `high`. In Anthropic's tests the pass rate matched running everything at `high`, while cost was about 40% lower.